A paralegal at a property firm has a Python script that sends each sublease to Claude and asks for bullet points. The summaries read well, but every run arranges them differently, and she spends her mornings rearranging them by hand. She already has a folder of past contracts with summaries her team liked.

Those past summaries are the fix. The Claude Cookbook guide "Summarization with Claude", published August 7, 2024, calls the technique multi-shot or few-shot learning: the prompt includes examples of finished work. Its version appends three pairs, each an original document followed by its summary, and sends the prompt to `claude-sonnet-5-5` through the Messages API. The examples help the model understand what kind of summary is wanted and bring some structure to the output. She picks three contracts with their approved summaries and adds them after her summarizing instruction.